A new principal investigator is about to drop draft manuscripts and spreadsheets into Claude simply to see what happens. He hasn't thought about how he wants the collaboration to go.

Claude Academy's course "AI Fluency for Scientists (beta)" advises doing some planning first. Before giving an AI his work, he should develop a plan for how he will collaborate with it and decide what data he feels comfortable sharing with it. The course's opening section, "Lay the groundwork", is devoted to this step. By its end he will understand different approaches for collaborating with AI and will have rules for what he wants to share. The next section then moves on to giving the AI the context and goals that it needs.